**Q: I set `mode: observe` to try out Claude Approvals. My classifier lists `comment` and `labels` as tools but does neither, and I see no new review threads. Broken?**

That matches how observe mode works. In Claude Approvals, which is in public beta for Team and Enterprise plans, a classifier run in observe mode keeps only `findings` and `code` from the `tools` list in its `def.yml`. The `comment`, `labels`, and `reviewers` entries are dropped.

For the missing threads, check the comment that explains the verdict: Approvals can list new findings there in place of new review threads.

These limits apply while your policy file says `mode: observe`, or while every rule that names the classifier and matches a changed file says so.